**Self-test: match the request to the Claude for commerce plugin command**

The Claude Code plugin that ships with Claude for commerce, Anthropic's open-source blueprint for shopping and merchant agents, has four commands that span the route from nothing to a tested agent. Name the right one for each request, then check below.

1. A cheese importer has no agent yet and wants one for customers.
2. A luggage brand has an agent and wants it to handle one additional flow.
3. A phone carrier wants agent testing wired into its continuous integration (CI) pipeline.
4. A toy marketplace built its own agent last year and wonders how it differs from the blueprint.

**Answers**

1. `/scaffold-commerce-agent`, the command for a new agent.
2. `/add-commerce-flow`. It extends an existing agent by a single flow and does three things: copies the flow's skill (a module that the agent loads on demand), wires the tools that the flow calls, and writes the flow's first eval cases.
3. `/author-commerce-evals`. The suite it builds contains a runner, opening cases written against the carrier's own catalog, and a replay gate for CI.
4. `/review-commerce-agent`. It maps the running agent, sets it beside the reference, and converts the parts that the marketplace chooses.

**Bonus.** Two commands write eval cases. How do they differ? `/add-commerce-flow` writes the first cases for the one flow it adds, whereas `/author-commerce-evals` builds the suite, including the runner and the CI gate.

**Second bonus.** Who decides what `/review-commerce-agent` converts? The team does, by picking the parts.